No ad money is spent until the advertiser explicitly resumes a campaign: that is the safeguard claimed for a Claude plugin that builds Google, TikTok, and Meta campaigns from chat. Each campaign begins in a paused state, and creation includes a step where the user previews and confirms it. The claim comes from the Claude marketplace listing for AdWhispr Ads.